**`tool_set_changed`**

`tool_set_changed` is how the Claude API reports that a plain tool was added or removed in the middle of a conversation. It arises from the preserved-thinking prefix check, which confirms that what precedes a replayed `thinking` block has stayed the same. On a model that runs the check, Claude Fable 5.1 for example, the effect matches that of editing a tool definition: every thinking block produced before the addition or removal becomes invalid.